Removing a line from a config file changed nothing. A developer at a solar installer dropped `enabled` from the values that his script sends for a Slack channel, expecting the channel to follow its workspace again, but Claude stayed off.

In the Claude Tag API (beta, Claude Enterprise organizations only), a setting left out of a request keeps its value. To make a channel or workspace inherit a setting again, he has to send `null`, which is `None` in the Python SDK:

```python
client = anthropic.Anthropic()

channel = client.beta.organization.claude_tag.slack_channels.update(
    "slch_011CZkZmRt4vNq8sHbYw2KdX",
    settings={"enabled": None},
)
```

Clearing has consequences worth checking first. Clearing a stored `false`, as here, can turn Claude on. Clearing a guest policy of `restrict`, which keeps Claude from answering while a Slack guest is present, can let Claude answer with a guest in the channel. The call needs an Enterprise Admin API key.